**Q: I assumed the create response would flag it if a message thread can't handle async results that arrive later. Which field should I read?**

No field reports that. Some message threads (Messages API, beta header `message-threads-2026-08-12`) take no late results at all, a late result being the one you send once a long async tool call has finished. You learn that a thread is one of them only by sending the result in a continue request and getting a 404 with `error.details.error_code` set to `thread_not_found`. The error doesn't give a reason, so it looks the same as an expired thread.

Write the code to try the continue request, catch that 404, and replay your own copy of the conversation, with the result, in a new create request.